**Flagging values by format or by list**

Sometimes a value extracted from a clinical note must fit a regular expression, and sometimes it must be one of a fixed set of options. Anthropic's clinical-note-extract skill (anthropics/healthcare) has a validation kind for each case. A non-matching `value` is flagged against the `regex` parameter by the `pattern` check, while a `value` missing from the `values` list is flagged by the `enum` check. That list is visible to the extraction worker, so it should exclude candidate answers the worker is not meant to see. With parameter contents elided:

```
"check": {"kind": "pattern", "regex": ...}
"check": {"kind": "enum", "values": ...}
```